Which data does your AWS KMS key protect in a Claude Enterprise organization? The moment of adding the key is the starting point, and data written from then on is what it covers. That same irreversible step affects all users by disabling or altering some features, so let them know what's different. Both effects come with customer-managed encryption keys (CMEK) on Claude Enterprise.